Before handing a sales analysis to an AI assistant, a finance manager at a furniture retailer wonders what background to give it. A full folder of company documents is too much, and a one-line request leaves out how her team defines its numbers.

Business Context Skills - Automations.app, a plugin listed in the Claude marketplace, includes a skill for this step: `business-context-agent-brief`. According to the listing, it prepares a concise, scoped business context brief for an AI assistant. The brief uses three inputs: authorized facts, metric definitions and assumptions.

It suits her because the brief is described as both short and limited in scope, and metric definitions are among the things it draws on. She can get the skill by adding the plugin, which holds 12 business context skills, through its "Add to Claude" link.